Facing an unfamiliar legal question on a new clinic case, a student doesn't know which statutes to read first. His supervisor expects an analysis memo and a first pass at a document by next week.

The legal-clinic plugin in Anthropic's Claude for Legal splits that work across three commands. `/legal-clinic:research-start` gives him a research roadmap made of statutes, case law and search terms. `/legal-clinic:memo` produces an analysis memo scaffolded on IRAC (issue, rule, application, conclusion), and it flags the research gaps, so he can see what still has to be looked up. `/legal-clinic:draft` writes a first draft of a common clinic document.

Anthropic states that each output from these plugins is a draft for attorney review. A lawyer reviews, verifies and takes professional responsibility for anything that goes out.